**I'm at an investment firm and spend a lot of time getting ready for board meetings. Has any venture firm used Claude Cowork for that?**

Airtree has, according to Anthropic's post of April 9, 2026. The venture firm used Claude Cowork to build a board prep workflow. That workflow pulls from three kinds of material: a portfolio company's Drive, Slack updates and competitor news. What it gathers is cross-referenced against the previous prep, so each round of Airtree's board preparation is checked against the one before it.